A Claude Platform (Claude Console) organization cannot call `POST /v1/organizations/plugin_marketplaces/validate_archive` to test a plugin marketplace `.zip`, and neither can an organization with HIPAA readiness switched on. The reason is that this route, named Validate Plugin Marketplace Archive, belongs to the Plugins API, which is offered only to organizations on Claude Enterprise.